An analyst at a research firm points his agent at a very long annual report, and the entire page text lands in the conversation. He had assumed something between his driver and the model would trim it.

Nothing does. In the browser toolset (`browser_toolset_20260801`), a beta helper of the Anthropic TypeScript SDK, the text of a reading member such as `get_page_text` is sent uncut, so the driver must bound its length before returning it. He picks a maximum and slices the string himself.

For what to return in general, each member's signature in the base class `BetaAbstractBrowserToolset20260801` gives its return type. A returned string is text for the model to read. From an action such as a click, that string should be one line at most. His `left_click` had been returning a multi-line debug dump, which he shortens to a single line.